**Reading `error_max_turns` and `error_max_budget_usd` results**

A Claude Agent SDK run that ends with the result subtype `error_max_turns` hit its turn ceiling, and one that ends with `error_max_budget_usd` hit its estimated-spend ceiling. The subtype arrives on the `ResultMessage`, checked like this in TypeScript:

```typescript
if (message.type === "result" && message.subtype === "error_max_budget_usd") {
  console.log(`Stopped: ${message.subtype}`);
}
```

Out of the box the loop is uncapped on both counts. The ceilings come from `maxTurns` and `maxBudgetUsd` in TypeScript, or `max_turns` and `max_budget_usd` in Python.